Slack's own identifiers, like `C0456EFGH` for a channel and `T0123ABCD` for the workspace it is in, appear in the Anthropic Terraform provider's `anthropic_beta_claude_tag_slack_workspaces` data source. The channel value is the read-only string `channel_id`, beginning with `C` or `G`, and the workspace value is `workspace_id`, beginning with `T`. Together they form a `slack` object that identifies the channel under that other workspace. That object is nested in the `slack_grid_channel` source level of `items.sources.model` and `items.sources.reply_mode`.